**Q: I keep reading about lead cables in Lake Tahoe. Were those still carrying phone calls when the Tahoe Lead Removal Project got involved?**

No, they had been out of service for decades. According to Anthropic's case study on the Tahoe Lead Removal Project, the six miles of lead telecommunications cable running through Lake Tahoe were originally laid in 1955 and had been unused since the 1980s. They were decommissioned lines by the time residents discovered them. The case study describes the result as a complex environmental and regulatory puzzle, and a lawsuit filed in 2021 compounded it.